**A 20,000 read, 81,000 written pattern in usage data**

Usage numbers showing 20,000 tokens read and 81,000 written, on a conversation of about 101,000 tokens that was already cached, appeared on four models in Anthropic's Messages API test of October 20, 2026. The read portion was the system prompt, and everything after it was rewritten to the 5-minute cache. It happened going to `high` on Claude Opus 5.5 and Claude Haiku 5.5, and going to `low` on Claude Fable 5.1 and Claude Sonnet 5.5. The cause each time was a top-level effort change in mid-conversation.